**Listing Claude Tag's Slack channels through the Claude API**

The beta Claude Tag organization API, part of the Claude API, has an endpoint called List Slack Channels at `GET /v1/organizations/claude_tag/slack_channels`. One request covers one Slack workspace, and the channels come back sorted by `created_at`, with the newest first.

The result is not a directory of the workspace. Only channels that are set up appear in it, and a channel that is not set up is omitted. The full list of a workspace's channels is held by Slack.

The workspace is selected with the required string query parameter `slack_workspace_id`. Two identifiers could be confused here. The parameter expects Slack's own identifier for the workspace, a value such as `T0123ABCD`, which is what a channel object carries in `slack.workspace_id`. The `id` of the workspace object is a different value and is not the one to send.

A successful response has two top-level fields. The first, `data`, is an array of `BetaClaudeTagSlackChannel` objects in newest-first order. The second, `next_page`, is a string cursor for the following page, and it is null when the current page is the last.

The documented example response shows a channel object with these members:

- `id`, and `type` with the value `"slack_channel"`
- the timestamps `created_at` and `updated_at`
- `slack`, holding `channel_id` and `workspace_id`
- `settings` and `sources`

In that example, `settings` and `sources` have the same six members: `enabled`, `environment_id`, `guest_policy`, `instructions`, `model` and `reply_mode`.